**When one MCP entry isn't enough**

Derek, an administrator at a marketing agency, is adding an MCP server that uses a confidential OAuth client. He has installed a script that supplies the client secret on the agency's Macs and on its Windows PCs, at a different path on each. He looks for a way to list both paths in a single server entry.

In the Enterprise Admin Console for Claude Desktop 3P, the field for this script is **Client secret helper script**, and an MCP server entry holds only one path for it. The **Per operating system** values cover **Headers helper script**, **Environment helper script**, **Command**, and **Arguments**, not this field.

For a fleet of macOS and Windows devices, Derek adds one entry for each operating system. One entry has the macOS path, and the other has the full Windows path under `C:\Program Files`, with its drive letter.